**Is there anything visual, no coding needed, that shows how close we run to our Claude API rate limits across time?**

Look at the rate limit charts in the Console. Anthropic launched them on September 5, 2025 on the Console Usage page, linked at the time as `console.anthropic.com/settings/usage`. The charts let developers monitor two things over time: API rate limit usage and caching rates. The Console's address changed afterward. On September 16, 2025, the Anthropic Console was renamed the Claude Console at `platform.claude.com`, with `console.anthropic.com` set to redirect there automatically after January 12, 2026.